**Q: Is it true that the `_wo` arguments in the Anthropic Terraform provider stay out of my state file?**

Yes. Write-only arguments, such as `headers_wo` on the `anthropic_beta_telemetry_destination` resource, are never stored in Terraform state, and they are never shown in plan output either. Setting one needs Terraform 1.11 or later.

There is a consequence for updates. Terraform cannot see when a write-only value changes, so editing the value alone does not send it. To send a new value, also change the argument's `_wo_version` companion. For `headers_wo`, the map of request headers sent with every delivery to an OpenTelemetry destination, that companion is the number argument `headers_wo_version`.